`ANTHROPIC_API_KEY` is the environment variable from which the default Anthropic SDK client and the `ant` CLI automatically read a key for the Admin API, the organization management endpoints. It can hold an Admin API key (`sk-ant-admin...`) or an organization-scoped API key linked to a user or service account. Either one covers most Admin API endpoints, not all. Organization admins create Admin API keys in the Claude Console.

```bash
export ANTHROPIC_API_KEY=sk-ant-admin...
```